`config.py` is the configuration module of `commerce_common`, the package shared by the shopping agent and the merchant agent in Anthropic's anthropics/commerce-agents repository. It holds `BaseAgentConfig`, which covers seven areas: identity, models, budgets, capabilities, memory, caps and long sessions. The module also contains `append_only_history`, which picks the turn loop from the model.